**Sorry, I'm new to all this. Does Revax only do the big full research answers, or can it do smaller jobs too, like finding a document?**

It handles smaller jobs as well. Alongside full research, Revax, the AI tax research assistant for accountants and tax advisers listed in the Claude marketplace, offers three other things. One is fast document search across the connected knowledge base. Another is retrieval of cited passages, which Revax says lets you verify every claim in an answer by reading the passage it cites. The third is access to your own past research conversations, so you can return to work you did with Revax earlier.